**Reusable command or one-time answer**

Two prompts about the same brand docs in Claude Cowork can lead to very different results: a reply that serves once, or a command that can be used again and again. The deciding factor is how the prompt describes the deliverable. Asking only for "brand guidelines" yields the single reply. To get the reusable command, ask for the skill by name, using wording like "a shared skill called /on-brand."